# Worked example: one row through the Migration Kit's gap inventory

In the Claude Code Migration Kit, the gap inventory is a table with a row for every code site where the target language demands something the original language left implicit. Suppose the target is Rust, the gap is ownership and lifetimes, and one site is hard to classify. The prompt `prompts/02-gap-inventory.md` directs Claude to handle it as follows.

**Proposal.** Complex cases are worked first, so this site comes early. Claude traces how the value actually flows through the code and proposes a target translation, citing the call sites that prove it: where the value is created, where it changes and where it escapes.

**Attack.** Two skeptic reviewers challenge the entry as part of a batch grouped by file or struct. They work in parallel and in separate contexts, and neither sees the other's verdict. Each must cite the line that justifies its call. Both run on the `[reviewer model]` set in the migration's Model plan; inheriting the session default is a deviation that has to be logged.

**Revision.** If a reviewer refutes the entry with evidence, Claude revises it once and resubmits.

**Outcome.** Should the entry remain contested, the row becomes UNKNOWN. Guessing is not allowed, so the row enters the table with the question the human needs to answer. It still receives a deterministic translation: the most conservative representation the target language offers, plus a greppable TODO marker. An implementer who reaches this site ports it mechanically, and the open question survives as a searchable artifact rather than stalling a batch.

After the first 20 rows, Claude is told to stop and show the human before fanning out to parallel agents.